**The USD 9,000 customer**

To a customer who has spent USD 9,000, a win-back email comes across as a mailing list message. A call from the business owner can be the better approach in such a case, and the owner should be told so directly. This example appears in the review-reputation skill of Anthropic's Small Business plugin, which instructs Claude to state plainly when an owner's call would beat a coupon.